In a multi-turn Claude conversation, one kind of block from earlier assistant turns can end up cached even though it can't be marked for caching itself. It is stored alongside the surrounding content, and reading it back from the cache counts toward input tokens. These are thinking blocks, which Claude prompt caching does not allow to be cached directly with `cache_control`.